**I'm trying out the Claude Gateway Terraform module in a brand-new GCP project. There's no VPN or private DNS yet, and the Cloud Run service is internal only. How do I get through the OAuth setup?**

Complete the OAuth bootstrap from inside the VPC. The module's README suggests this for a greenfield trial that lacks the private-access networking (a Private Service Connect endpoint, a Cloud DNS private zone for `run.app`, and on-prem routing). Its example is a browser proxied through a VM in the VPC, using an SSH SOCKS tunnel over IAP. Your browser's requests then go through that in-VPC machine, which matters because the service defaults to `INGRESS_TRAFFIC_INTERNAL_ONLY` and has no public URL.